**The HIPAA-ready configuration and moving Claude Design projects**

The HIPAA-ready configuration lets an organization move projects from standalone Claude Design (claude.ai/design) to Claude, but only after an owner turns on both Artifacts and Design. The Business Associate Agreement (BAA) doesn't extend to what moves. Projects and design systems that arrive in Claude this way are outside its coverage, so they must not contain protected health information (PHI).